**Security posture request returns 400**

*I tried filtering my Compliance API Security posture call with a query string so I'd only see failed controls. Now it returns 400. Did I get the filter name wrong?*

No filter name would have worked. The Security posture results endpoint accepts no query parameters at all, and a request carrying any of them is rejected with 400. Remove the query string, fetch the full response, and filter the `controls` array in your own code.

If the 400 persists once the URL is clean, check your headers. `anthropic-version` is required on this endpoint, and leaving it out also returns 400. In cURL, the header is added like this:

```bash
-H "anthropic-version: 2026-10-21"
```